**Q: `ant apply` dropped a `claude-lock.json` in my repo. Generated file, so it goes in .gitignore, right?**

No, commit it. In the `ant` CLI (version 1.30.0 introduced the command), `ant apply` creates and updates agents, environments, skills, memory stores, and deployments from files in your repository, and `claude-lock.json` is the lockfile that it writes. With that file committed, later runs update the same resources instead of creating new ones. This holds whether the next run happens on your own machine or in CI, so a pipeline that checks out the repository needs the lockfile to be there in order to target the resources you already made.